**`server_unavailable_` reasons in the diagnostic report**

A `no_verdict` reason beginning with `server_unavailable_` tells you that the model provider behind your LLM gateway couldn't run the Auto mode review this time. The one exception is `server_unavailable_disabled`, which means that the provider has turned the review off and needs a different fix. For every other reason with this prefix, run the test again later in a new Claude Desktop session. If the line keeps appearing, share the diagnostic report with your Anthropic representative.